**Q: Before I ship, can you give me a checklist of what the Java example sets when it starts a Claude Managed Agents session with a GitHub repo mounted?**

It makes five calls on `SessionCreateParams.builder()`. `.agent(...)` names an agent that already exists, `.environmentId(...)` names the environment, `.asyncTools(...)` receives a `BetaManagedAgentsSessionAsyncToolsEnabledParams`, `.addVaultId(...)` attaches the vault with the GitHub MCP credential, and `.addResource(...)` mounts the repository. The built params go to the beta `create` method:

```java
var params = SessionCreateParams.builder()
    .agent(agent.id())
    .environmentId(environment.id())
    .asyncTools(BetaManagedAgentsSessionAsyncToolsEnabledParams.builder().build())
    .addVaultId(vault.id())
    .addResource(BetaManagedAgentsGitHubRepositoryResourceParams.builder()
        .url("https://github.com/org/repo")
        .mountPath("/workspace/repo")
        .authorizationToken("ghp_your_github_token")
        .build())
    .build();

var session = client.beta().sessions().create(params);
```

Create the agent once during setup and reuse its stored ID rather than creating it in the request path.